**Q: Can you walk me through the layout of the Reconciliation Gaps page from top to bottom?**

The standalone HTML dashboard of the tres-recon-gaps skill (TRES Finance plugin for Claude Code) starts with a sticky header that holds the logo and a refresh timestamp showing when the page was loaded. The main area follows in this order:

1. A page title row with "Reconciliation Gaps" and a subtitle.
2. A grid of 5 summary metric cards.
3. A toolbar with a search input, 3 selects and an item count pill.
4. Collapsible asset groups, each with a group header and a table.

Outside the main area sit a plug modal overlay, an auto-fill modal overlay and a toast, which is the notification shown at the bottom-right.